**Q: I assumed every citation in a product-legal launch review gets sorted into `[settled]`, `[verify]` or `[verify-pinpoint]`, including cases pulled from CourtListener. Right?**

No, those three tiers are for citations from model knowledge. Under the launch-review skill in Anthropic's claude-for-legal repository, a citation retrieved by a tool keeps the tag of its source: `[Westlaw]`, `[CourtListener]`, `[regulator site]` or the MCP tool name. Citations found through web search remain `[web search — verify]`. Citations that the user supplied, whether in the PRD or in seed materials, remain `[user provided]`. The skill tells Claude never to strip or collapse these tags.